Skills need somewhere to run, and in the Claude Messages API that place is the container belonging to the code execution tool. A request that uses Agent Skills (modular packages of instructions and resources for Claude) therefore includes the code execution tool. The request also has to say which Skills it wants, giving a `type` and a `skill_id` for every one. A request using two Skills supplies that pair of values twice, in the list named `container.skills`.